A team lead at a bike-sharing company is splitting an upgrade into tickets. The fleet-rebalancing agent already points at `claude-fable-5-2` in place of `claude-fable-5-1`, and she wants the remaining work written down.

Migrating from Claude Fable 5.1 to Claude Fable 5.2 has five review items:

1. **History edits.** If your code builds the `messages` array itself, run the test in the migration guide's prefix check section.
2. **Model switches.** Most models can't read Claude Fable 5.2's thinking blocks, so check which router or fallback switches keep the reasoning.
3. **Computer use.** Outside Amazon Bedrock, `computer_20251124` returns a 400 error. Declare `computer_toolset_20260801` instead.
4. **Advisor tool.** A Claude Fable 5.2 executor needs `claude-fable-5-2` or `claude-mythos-5-2` as the advisor's `model`.
5. **Evals.** Rerun them with an effort sweep starting at the default, `high`.